**I set `cleanupPeriodDays` to 0 in Claude Code so it would never delete anything. Why doesn't it accept that?**

Zero doesn't mean "forever" for this key. In Claude Code, `cleanupPeriodDays` is the number of days session transcripts and other application data are kept before deletion. It must be a whole number of at least `1`, so `0` fails validation.

For long retention, choose a large number instead. A value of `3650` works:

```json
{
  "cleanupPeriodDays": 3650
}
```

The key is accepted in user, project, local, and managed settings files, and the default is `30` when you leave it out. The mix-up is easy to make because a related key, `desktopSessionCleanupPeriodDays`, does accept `0` and uses it to mean no age limit for Claude Desktop Code tab transcripts.